**Can I test my plugin marketplace before hooking it up to claude.ai? I only have it as a local folder.**

Yes. Zip the marketplace directory and send it to Validate Plugin Marketplace Archive, an endpoint of the Plugins API: `POST /v1/organizations/plugin_marketplaces/validate_archive`. It checks whether the uploaded marketplace would synchronize into claude.ai and returns a report. The marketplace is neither connected nor stored, so the call works as a dry run. You need an Admin API key with the `read:plugins` or `write:plugins` scope. The Plugins API is available to Claude Enterprise organizations only, and not to those with HIPAA readiness enabled.

```bash
curl https://api.anthropic.com/v1/organizations/plugin_marketplaces/validate_archive \
    -H 'Content-Type: multipart/form-data' \
    -H 'anthropic-version: 2026-10-21' \
    -H "Authorization: Bearer $ANTHROPIC_API_KEY" \
    -F 'archive=@/path/to/archive'
```